Marta's travel-planning bot, written in Kotlin, runs the first thing Claude asks for and then prints a half-finished reply. Asked to compare forecasts for two cities, it fetches one and stops.

Her MCP (Model Context Protocol) client needs a tool-use loop. In the tutorial's setup, with model `claude-haiku-5-5`, Claude can request several tools in a single turn and can ask for more once it has read the results. The `processQuery` function in the Kotlin MCP client tutorial therefore executes every requested tool, returns all results in one message, calls Claude again, and repeats. The loop ends when Claude answers with no tool calls, or when a cap is reached:

```kotlin
private const val MAX_TOOL_TURNS = 10
```

The rounds run inside `repeat(MAX_TOOL_TURNS)`. This Kotlin client speaks protocol version 2025-11-25, as supported by the latest stable Kotlin SDK, so servers accepting only 2026-07-28 are out of reach.